**Q: Batch jobs on the Claude API: do I need separate batches for US-only and global requests?**

No. The Claude Batch API supports the `inference_geo` parameter, and each request in a batch can specify its own value. One batch can hold some requests with `inference_geo: "us"`, which run only on US-based infrastructure, alongside others with `inference_geo: "global"`, which may run in any available geography.

The parameter is supported on Claude 4.6 and later models, so include it only for those. Your workspace settings matter too: `allowed_inference_geos` restricts which geos the workspace can use, and `default_inference_geo` supplies the fallback geo for a request that omits `inference_geo`.